SEC Press Releases is an open RSS feed at `https://www.sec.gov/news/pressreleases.rss`, covering rules, enforcement and speeches in press-release form only. The SEC's RSS hub is sec.gov/about/rss-feeds. Separate EDGAR structured-filing feeds at sec.gov/structureddata/rss-feeds update every 10 minutes during business hours. The Regulatory Source Catalog for the reg-feed-watcher skill in Anthropic's regulatory-legal plugin, verified as of May 2026, adds that news of adopted rules typically also posts to the Federal Register and should be deduplicated.